**When one person's cleanup changes a colleague's Outlook settings**

Two people who use Claude for Outlook from the same browser profile have separately keyed writing data but common Writing style and Instructions fields. If one of them clears learned writing data, the other keeps whatever was stored under their own key, yet sees both shared fields changed. Data saved when no per-user key existed is removed too, on the grounds that it may be the deleting user's. The setting that behaves this way is "Delete what Claude has learned about my writing".